**What goes in the URL for the Compliance API file download? File name? Chat ID?**

Neither. The Claude Compliance API endpoint `GET /v1/compliance/apps/chats/files/{claude_file_id}/content` has a single path parameter, `claude_file_id`. It is a string that holds the file's tagged ID, meaning an ID that looks like `claude_file_abc123`. With that example ID, the path becomes:

```
/v1/compliance/apps/chats/files/claude_file_abc123/content
```

The same parameter also accepts the id of any `project_file` that a project's attachments endpoint returns, so that id goes in the same position in the path.